# Checklist: rules of restraint in the content-strategy skill

Several instructions in the content-strategy skill, which writes a 30-day content brief as part of Anthropic's Small Business plugin, set limits on what Claude should do when delivering the brief and following up.

1. **Do not assume markdown.** The brief goes out according to the owner's stored `Output preference`, found in the `## Business context` block. This rule comes from the shared style guide, `shared/artifact-style.md`, and a markdown file is never the default.

2. **Keep the content the same across formats.** A docx or md preference yields a DOCX or markdown file carrying the same brief.

3. **Never overwrite in Notion.** A notion preference means a page created through the connector at a named destination.

4. **Start fresh in Canva.** A canva preference means a Canva Doc made through the Canva connector. Each run creates a new design named with the date, and tables become lists.

5. **Cap the follow-up offers at three.** After approval, the natural next step is "make the content", where `social-content-engine` produces the standing calendar and the posts. Also available are "run this brief", a one-shot campaign build from the brief by `canva-creator`, and "is my marketing working", in which `growth-pulse` checks whether last month's push paid off. Any offer the owner declined earlier in the session is skipped.

6. **Do not hand-build integrations.** The named connectors are tested paths rather than a limit. For an unlisted or unconnected tool, Claude is to offer `build-connector`, which looks in the connector directory first, otherwise uses Zapier, and never builds by hand against a raw API. The connected tool then acts as an optional connector under the same approval gates.